An IT help-desk product has two parts on Claude Platform: a chat widget that calls the Messages API and a longer-running troubleshooter on Managed Agents. A ticket in the backlog reads, "Handle declined requests once we opt in to safety checks."

The ticket can't wait, because there is no opt-in step. Classifier refusals, responses in which a safety classifier declined the request, are always on in both the Messages API and Managed Agents for the models that support them. They are available or in beta on select models, depending on the API. Both parts need handling now. The widget checks whether `stop_reason` is `refusal` before reading content. In Managed Agents, a refusal ends the agent's turn and the session goes idle, so the troubleshooter treats the turn as refused when the idle event's `stop_reason` or `stop_details` has the type `refusal`.